**Q: I'm new to this. I want my Claude chatbot to keep a running summary in the background, but when should it make the first one, and how often should it refresh it?**

The Claude Cookbook's instant compaction pattern (Python Anthropic SDK, class `InstantCompactingChatSession`) uses two token thresholds for that summary, which it calls session memory:

```python
def _should_init_memory(self) -> bool:
    return (
        self.session_memory is None
        and self.current_context_window_tokens >= self.min_tokens_to_init
    )

def _should_update_memory(self) -> bool:
    if self.session_memory is None:
        return False
    tokens_since = self.current_context_window_tokens - self.tokens_at_last_update
    return tokens_since >= self.min_tokens_between_updates
```

The first memory is created when none exists and the context reaches `min_tokens_to_init`, which defaults to 7,500. Refreshes happen only after memory exists, once the tokens added since the last update reach `min_tokens_between_updates`, which defaults to 2,000. These are low demo values; production code would use higher ones.